The quality checklist bundled with the initiating-coverage skill in anthropics/financial-services, Anthropic's repository of financial-services agents and skills, asks for 1,500-2,000 words of scenario analysis in an initiation report. The bull case gives specific parameters and catalysts, the base case gives a detailed rationale, and the bear case gives specific triggers. Each of the three scenarios also receives a probability assessment.